"Mid-size commercial clients, really anyone who values quality" is the kind of reply a small business owner gives when asked who their ideal customer is, and it contains nothing a prospect search can filter on. It also tends to reflect the customers the owner would like to have, whereas sales records show the ones who pay. Because the difference between wish and record is usually where the insight lies, the lead-finder skill in Anthropic's Small Business plugin lists this question as a gotcha and steers Claude away from asking it.